While drafting next year's budget for a tutoring app, an engineer copies Anthropic's published savings percentages for Claude into a spreadsheet and multiplies them against current spend. The forecast is shaky for two reasons.

First, the cost and quality figures for Claude Platform levers such as prompt caching, effort and multimodel setups reflect list prices at the time of measurement, and they drift as models and prices change. Second, the app's own traits move the numbers: its escalation rate (how often work goes up to a stronger model), how cleanly its tasks split into parts, and how long its transcripts run.

The engineer should measure on the tutoring workload itself. That means sampling real sessions from production logs, writing an outcome check for each, and recording cost per task beside the score. The measuring method stays the same as prices and models change.